**Q: I've found the Zoom recording I care about. How do I get its transcript and the follow-up items out of it?**

Call `get_recording_resource` on the Zoom MCP server. Its argument is named `meetingId`, and the value can be a meeting UUID or a recording ID:

```text
get_recording_resource
  meetingId: "MEETING_UUID_OR_RECORDING_ID"
```

The Zoom plugin's zoom-mcp skill says to use this tool when the user needs recording-oriented data, and it lists five examples:

- transcript timelines
- summary segments
- next-step segments
- playback URLs
- recording metadata

For your request, transcript timelines cover the transcript, and next-step segments are the closest match for follow-up items.